**Troubleshooting entry: "There was an error logging you in"**

**Symptom.** You try to log in to your Claude account and receive a generic error message, such as "There was an error logging you in."

**Checks on your side.** Three steps apply to a generic Claude login error, and all of them concern your own connection and browser.

- Confirm that you are not using a VPN while accessing Claude.
- Disable every browser extension that is currently active.
- Clear the cache and cookies in your browser.

Try logging in again once these are done.

**If the error remains.** Check Claude's status page, status.claude.com, for active incidents. A service incident is a disruption that leaves Claude unavailable or significantly degraded for all or most users. Incidents are actual technical problems with Anthropic's systems, which sets them apart from capacity constraints, where the system is functioning normally under high demand.

**What the status page reports.** For each active incident, status.claude.com provides real-time updates on three things: the scope of the incident, its impact, and how far the resolution has progressed.

**Example.** A user on a laptop sees the login error in the morning. She disconnects her VPN, turns off two browser extensions, and clears her cache and cookies. The error appears again, so she opens status.claude.com to find out whether a confirmed incident is active and, if one is, what its scope and resolution progress are.